Some OpenTelemetry spans about Claude activity start in your environment and travel straight to the exporter that you use. These are SDK spans, produced by Claude SDK tracing in your client, as opposed to the spans that the Claude API emits for the model requests and tool uses that it runs. Wherever the exporter sends them, the receiving service is one you picked. It stores the delivered data outside Anthropic and applies its own controls for retention and access.